The Claude Tag API is a beta, and its beta header is `experimental-claude-tag-2026-10-21`. Among its endpoints are those for Bundles, the named sets of access (connectors, repositories, plugins, credentials, domains) that get attached to Slack channels or workspaces so that Claude can use a team's tools. Availability is restricted: only Claude Enterprise organizations can use the Claude Tag API, and that limit covers the Bundles endpoints too.